**Q: I was browsing Anthropic's knowledge-work-plugins repo on GitHub and came across something called the Message Card Components Reference. What is it for?**

It is a reference for building rich interactive messages in Zoom Team Chat chatbots. The file belongs to the partner-built Zoom plugin, a Claude plugin for planning, building and debugging Zoom integrations, and it sits inside that plugin's team-chat skill at this path:

```
partner-built/zoom-plugin/skills/team-chat/references/message-cards.md
```

The document starts with the JSON structure that a chatbot message follows, then catalogs the components that can go into a message, such as text, buttons, dropdowns, key-value fields and images. It also gives complete sample cards for a build notification, an approval request and an error notification.